# How to keep an MCP Events push subscription running through failures

These steps apply to clients of `events/stream`, the long-lived push request in the MCP Events extension (SEP-3415, created 2026-10-05, Final). The SEP is a historical record, so confirm requirements against the current MCP specification.

1. **Remember the subscription and its cursor.** Keep the event `name`, the `arguments` and the latest `cursor`, the opaque marker of the subscription's position. A reconnect needs the same subscription and the last known cursor.

2. **Watch the heartbeat.** The server MUST send `notifications/events/heartbeat` periodically. Its arrival shows that the connection works and there is simply nothing to deliver. The same writes let the server discover that a client has left, because writing to a dead connection fails, and then free the subscription and its upstream resources.

3. **Stay connected after an error notification.** `notifications/events/error` describes a recoverable problem, for example code `-32603` with message `UpstreamError` after one upstream fetch fails. The server retries and resumes on the open stream. The only notification that ends the subscription is `notifications/events/terminated`.

4. **Accept a new cursor after a gap.** If events were skipped, for instance because the cursor is older than the upstream retains, the server sends a fresh `notifications/events/active` with `truncated: true`. Store the cursor it carries and keep reading, because delivery continues.

5. **Reconnect when the stream is lost.** If the HTTP connection drops, or the server stops sending on stdio, issue a new `events/stream` for the same subscription with the last known cursor.

6. **Add jitter.** Clients SHOULD pause for a random delay before reconnecting. Otherwise a server restart brings every client back at the same moment.